# Decision guide: distributing a customized Claude plugin

A plugin in Claude packages the skills and connectors for a role. When you customize one, the session finishes with a packaged `.plugin` file, and three routes can carry your version to other people.

**Send the file** when you want a direct handoff. You pass the `.plugin` file along, and each teammate opens the plugins page and selects `Add` › `Upload plugin`.

**Host it on GitHub** when you expect to keep revising the plugin. Push the plugin folder to a repository that is set up as a marketplace; that setup is a condition of this route. Teammates add the marketplace, add the plugin from it, and can check for updates after you push new changes.

**Hand it to an admin** when a whole organization or department should run one version. An admin can add the plugin for the organization. On Enterprise plans the admin can also give it to a single group, so that everyone in that department receives the same pre-configured plugin.

| Need | Route |
|---|---|
| Give a copy to a few teammates | Send the `.plugin` file |
| Let teammates check for later updates | GitHub repo set up as a marketplace |
| Provide it across the organization | Admin adds it |
| Provide it to one department's group | Admin, on an Enterprise plan |

Editing rights are worth settling before you choose. People can edit Anthropic's pre-built plugins and the ones they add or build themselves. They cannot edit a plugin that their organization manages, nor one that a teammate shared with them.